`by_plugin` is a value of `installationPreference` that Claude Desktop v20.3155.1 (2026-12-24) introduced for third-party (3P) deployments. When an entry in `allowedPluginMarketplaces` uses it, the entry's `plugins` can set each plugin to `available`, `auto_install`, `required`, or `not_available`. Administrators should update all devices first, because older versions of Claude Desktop ignore the entry, and so does Claude Code in a terminal.